The `notebook-review` command in Anthropic's anthropics/claude-cookbooks repository restricts the scope of its review of Jupyter notebooks and Python scripts. The first line of its body, flagged as important, states:

```markdown
**IMPORTANT**: Only review the files explicitly listed in the prompt above. Do not search for or review additional files.
```

Claude is therefore told to cover the listed files and to leave unlisted files alone, neither looking for them nor reviewing them.